**Q: I'm new to srt-proxy and trying to size the box it runs on. How much request and response data will it buffer?**

`srt-proxy`, the standalone HTTP proxy of Anthropic's Sandbox Runtime, caps buffered request bodies and response queues at 256 MiB together, counted across all connections.

Each connection has smaller bounds. Up to 1 MiB can be queued for the client on one connection. The bound on the request body depends on the runtime that the proxy runs under. Under Bun it is 4 MiB of request body per connection. Under Node, the runtime's own backpressure bounds the request body instead. These limits are fixed in `srt-proxy`.